# Pairing Session: When the Go Types Don't Match What You Want to Send

Two developers were working on a Claude API client built with the Anthropic Go SDK.

**Priya:** Three spots in this code fight the generated types. First, this tool entry. The struct has several fields and I can't tell which ones to fill.

**Marco:** Fill just one. `ToolUnionParam` is a request union, with an `Of`-prefixed field for each variant. Only a single field can be non-zero, and that's the one serialized. You need no workaround there.

```go
tool := anthropic.ToolUnionParam{OfBashTool20250124: &anthropic.ToolBash20250124Param{
	Type: "bash_20250124",
	Name: "bash",
}}
```

**Priya:** Second, suppose a request struct `p` has a field `x` that the API specifies as an int, and I want to send a float.

**Marco:** Request structs have `SetExtraFields`, which takes a `map[string]any` and puts non-conforming fields in the request body. If a key matches a struct field, the extra field wins.

```go
p.SetExtraFields(map[string]any{
	"x": 0.01,
})
```

**Priya:** Could I feed it a map from a form submission?

**Marco:** No. For security reasons, call it with trusted data only.

**Priya:** Third, what if the whole struct is the wrong shape, and I want a number where an object would go?

**Marco:** Then use the generic function `param.Override`. The type parameter names the struct being replaced, and the argument is the custom value. With `FooParams` standing in for a real type, this sends `12`:

```go
custom := param.Override[anthropic.FooParams](12)
```

**Priya:** So `SetExtraFields` works on keys inside the body, while `param.Override[T](any)` swaps out the struct itself.